**Team memo: launch scripts and agent teams after Claude Code 2.1.359**

We start many Claude Code sessions from scripts that use `--bg`, and we run agent teams, in which a lead session sends messages to teammates. Version 2.1.359 (January 5, 2027) brought three changes we need to act on.

**Argument order.** When no prompt is typed, commands that place `--bg` between an option and its value began exiting with an error in some cases. Rewrite them so the value comes first.

| Old form | New form |
|---|---|
| `claude -w --bg <name>` | `claude -w <name> --bg` |
| `claude --resume --bg <id>` | `claude --resume <id> --bg` |
| `claude --teleport --bg <session>` | `claude --teleport <session> --bg` |

**Ambiguous dashes.** `claude --bg` also began exiting with an error when it could misread an argument. Replace `-c-verbose` with the separate options `-c --verbose`. Look for two other cases in the scripts: a value for `--resume` that begins with a dash, and piped text made of one word that begins with a dash.

**Leads on older versions.** The release set a date of March 2, 2027. From then on, a newly started split-pane teammate refuses messages from a lead still running any version from 2.1.323 to 2.1.347. Restarting the lead fixes this. If a restart is inconvenient, run this in the lead:

```
/config teammateMode=in-process
```